**Does an agent's sandbox code get the full Claude API, same as my backend?**

*First week with Claude Managed Agents. I planned to let scripts in the cloud sandbox call whatever Claude endpoints they need, with networking set to `limited`.*

Not the full API. Managed Agents, a beta that uses the header `managed-agents-2026-04-01`, can run agent code in cloud sandboxes, and the Claude API rejects some calls that originate in sandboxes with `limited` networking. The supported way to keep a rejected call working is to make it from outside the sandbox. Many of these calls are still accepted before December 14, 2026, so a prototype may appear fine today. Plan the design so that the affected calls have left the sandbox before that date.